`MONGO_URI` is the required setting that holds the SRV connection string of a MongoDB Atlas cluster for the MongoDB Atlas cookbook for Claude Managed Agents. Alongside it, the notebook needs Python 3.11+ and Anthropic API access through an Anthropic API key. The cluster behind `MONGO_URI` can be a free M0 cluster, which runs vector search, full-text search, hybrid `$rankFusion` search and graph traversal. No paid Atlas tier is required.